The `hyperParameters` argument of `create_model_customization_job`, the `boto3` method that starts an Amazon Bedrock finetuning job, carries the training settings. The August 2024 Claude Cookbook tutorial for Claude 3 Haiku passes three keys: `epochCount`, `batchSize` and `learningRateMultiplier`. Its example values are 5, 4 and 1.0 respectively. Each value is sent as a string, which the Python code produces with f-strings:

```python
epoch_count = 5
batch_size = 4
learning_rate_multiplier = 1.0

hyperParameters={
    "epochCount": f"{epoch_count}",
    "batchSize": f"{batch_size}",
    "learningRateMultiplier": f"{learning_rate_multiplier}",
}
```